**Local session endpoints: new products on August 26, 2026**

The local session endpoints of the Compliance API, which return transcripts of sessions on users' machines, widened their coverage on August 26, 2026. They began returning Claude Science sessions, marked by the `product_surface` value `claude_science`, and Claude for Microsoft 365 sessions in Excel, PowerPoint, Word, and Outlook, marked by values beginning with `office_agents`. This coverage was in beta for Claude Enterprise organizations. Access used the existing Compliance Access Key with the `read:compliance_user_data` scope.